Sign-up for a crossword-hint app takes one tap, and the app knows its solvers only as rows in a database. Its developer wants Anthropic to treat each solver's Claude API traffic separately, and starts sketching a form to collect full names, assuming Anthropic will want them.

The form can be dropped. User profiles on Claude Platform let Anthropic tell end customers' traffic apart, and neither creating nor using them requires identifying information about those customers. An end customer is anyone who uses Claude through your product, as the solvers do.

The developer creates one user profile per solver. Anthropic gives each profile an opaque ID, and the app sends that ID with every request it makes for that solver. The ID is enough for a restriction or ban to apply to one profile instead of the whole organization.